A garden-design app should start an agent whenever a customer submits photos of a yard. The developer's draft defines the agent inside that request handler.

On Claude Managed Agents, an unguarded `agents.create()` beside `sessions.create()` makes a new agent per run, the #1 anti-pattern. A single Python script wraps creation in `if not os.getenv("AGENT_ID"):`.

Per-invocation code for a conversational or Outcome agent follows this order:

1. Load the agent and environment IDs from config or env vars.
2. Create the session and print its Console URL for live viewing, swapping `default` for the workspace slug.
3. Smoke-test when the job depends on MCP servers, credentials or locked-down hosts.
4. Open the stream, send the kickoff and loop.

```python
session = sessions.create(agent=AGENT_ID, environment_id=ENV_ID,
    async_tools={"type": "enabled"}, resources=[...], vault_ids=[...])
print(f"https://platform.claude.com/workspaces/default/agents/sessions/{session.id}")
```